A consultant at an engineering firm deleted a project in Claude last month, and now the team wants its conversations back. Rashid, Primary Owner of the firm's Claude Enterprise plan, wonders whether a fresh company-wide download will bring them back.

It won't. Messages, files, and projects deleted from the account are not included in Claude organization data exports initiated after the deletion. That holds whether an individual user deleted them manually or enterprise retention settings removed them. Since the project was deleted before Rashid would start his export, it will be absent from the file. If he wants other conversations captured, he needs to start the export, available to Team and Enterprise Primary Owners, before they are deleted by a user or by the retention settings.